**Where are project tags in the Compliance API?**

*I listed all our Claude Enterprise projects and there's no tag data in the results. Do I need a null check, or a different call?*

You need a different call. List projects leaves tags out. Get project details returns them in a `tags` object, which maps each tag key to its current value, as a chat's `tags` object does:

```json
{"tags": {"cost_code": "CC-4410"}}
```

A null check isn't necessary, since `tags` is never `null`. Expect `{}` in cases such as a deleted project or an organization that isn't eligible for tags. When the Compliance API can't read the project's tags, the request fails with a 503 error instead of returning an empty object, so handle that status separately.